Examples of how an institutional investor implemented AI and put it to use in its investment processes made up the "real business impact" topic of an on-demand Anthropic webinar on Claude's Financial Analysis Solution. The investor is a user of that solution, and Anthropic calls it one of Canada's leading institutional investors. Its name is British Columbia Investment Management Corporation, abbreviated BCI.